**Knowledge document activity types in the Claude Compliance API**

`claude_security_knowledge_document_created`, `claude_security_knowledge_document_updated`, `claude_security_knowledge_document_deleted` and `claude_security_knowledge_document_version_restored` are the four activity types that the Claude Compliance API uses for knowledge documents in Claude Security scan projects. In order, they record a document being created, changed, deleted, and having an earlier version written back as its newest version. A scan project's threat model is one example of a knowledge document. All four types appear in the compliance activity feed, which is returned by `GET /v1/compliance/activities`.